Charm Industrial is a small carbon removal company located in North America. It is a customer of Anthropic and uses the Claude Platform. Anthropic published a customer case study about the company, titled "Charm Industrial accelerates carbon removal operations with Claude," which lists its industry as "Beneficial Deployments," its company size as small, and its product as the Claude Platform.